**We've only used cloud environments so far. What security work lands on my team if we switch Managed Agents to self-hosted?**

With `config.type: "cloud"`, Anthropic runs the container. With `config.type: "self_hosted"`, Claude Managed Agents keeps the agent loop on Anthropic's orchestration layer while tools execute on your infrastructure, and these duties become yours:

- **Container hardening:** run non-root, use a read-only rootfs and drop capabilities.
- **Egress restriction:** limit the sandbox's outbound network access, since no default limit exists.
- **Key handling:** keep custody of `ANTHROPIC_ENVIRONMENT_KEY`, the credential for the environment's work queue, and rotate it.
- **Least privilege:** give the tool process only the permissions it needs.
- **Logs:** decide retention and handle redaction.